**Q: What does one user profile look like when the Claude API lists them? I expected little more than an ID and a name.**

It carries more than that. In the example response of the beta List User Profiles endpoint, `GET /v1/user_profiles`, each profile has `type: "user_profile"` and an `id` such as `uprof_011CZkZCu8hGbp5mYRQgUmz9`. The example's other fields are `access_type`, `created_at`, `updated_at`, `name`, `metadata`, `enforcement_status`, `enforcement_actions`, `policy_attestations`, `external_user_details` and `programs`.

This excerpt omits the last two, which are nested objects:

```json
{
  "id": "uprof_011CZkZCu8hGbp5mYRQgUmz9",
  "access_type": "application",
  "created_at": "2026-03-15T10:00:00Z",
  "enforcement_actions": [],
  "enforcement_status": "unrestricted",
  "metadata": {},
  "name": "Example User",
  "policy_attestations": {},
  "type": "user_profile",
  "updated_at": "2026-03-15T10:00:00Z"
}
```